**Data retention in Claude Enterprise is organization-wide**

Data retention in Claude Enterprise is the setting that controls how long conversation content is kept before deletion, and it applies to the whole organization. An administrator planning a rollout should choose the window against the data-governance policy the company already has for this class of content. Whoever owns that policy should be involved, so that the number is approved before anyone sets it. At the default, content stays indefinitely until the organization or its members delete it.